The developer of a video editing assistant wrote a small lookup service that picks a handful of relevant functions out of 600 for Claude. It works, but maintaining it takes time, and the developer wonders whether to retire it or keep it.

Claude Platform allows either route. The tool search tool is a server-side tool run by Anthropic: the API performs the search over the tool definitions in the request and loads the matches for Claude. Using it means adding `tool_search_tool_regex_20251119` or `tool_search_tool_bm25_20251119` to the Claude API `tools` list and setting `defer_loading: true` on tools that should load on demand. Both built-in variants are available on Claude 4.5 and later models, and the application runs no search code of its own.

Developers can also implement their own custom client-side tool search, so a team that prefers its own lookup logic is not limited to the server-side version.